# The early releases of the Foundry package for the Anthropic C# SDK

The Anthropic C# SDK has a separate package, `Anthropic.Foundry`, that contains its Foundry client. Between December 2025 and May 2026 the package went from a first release to a client with several authentication features.

The starting point is recorded twice. The release notes for version 0.1.0, dated 2025-12-01, listed two features: the Foundry client itself, and additional client methods for positional parameters, meaning arguments passed by their order in a call. The notes for version 0.2.0, dated 2025-12-10, repeated the same entries. Anyone tracing when the Foundry client first appeared will therefore find it credited to both versions.

January 2026 brought two releases eight days apart. Version 0.3.0, on 2026-01-06, added `EnvironmentUrl` to the client. Version 0.4.0 followed on 2026-01-14 and made `WithRawResponse` supported in the Foundry client.

Authentication was the subject of version 0.6.0, released on 2026-05-05. It added three things to the client at once: Workload Identity Federation, interactive OAuth and auth profiles.

**Review questions**

1. *Which release added `EnvironmentUrl`?* Version 0.3.0 (2026-01-06).
2. *A project on 0.3.0 wants `WithRawResponse` on the Foundry client. Which release introduced it?* The next one, 0.4.0 (2026-01-14).
3. *Did interactive OAuth and auth profiles arrive separately?* No, both came in 0.6.0 (2026-05-05), alongside Workload Identity Federation.